**After moving from Claude Fable 5.1 to Claude Fable 5.2 at `max` effort, our traces show subagents checking work the model just finished. Did we misconfigure something?**

Probably not, since Anthropic observed the same pattern. In an agentic coding product at higher effort levels such as `xhigh` and `max`, Claude Fable 5.2 used subagents to review its own work, while Claude Fable 5.1 didn't do so on the same tasks.

Watch the cost, because subagents can make up a large part of what a session costs. Check which model they use by default. If Claude Fable 5.2 starts more of them than your tasks need, first review any lines in the system prompt, skills or agent files that tell it to delegate.